**Compaction replies that contain thinking**

A compaction reply in Anthropic's November 9, 2026 test held a compaction block and then a thinking block. The test ran on Claude Opus 5.5 and Claude Fable 5.2 through the Claude API, with `prefix_mismatch_behavior` set to `"error"`. When that reply was sent back with one new user turn and nothing else altered, the request succeeded. When the same request also added a tool to `tools`, or reworded the system prompt, it got a 400 error. Compaction therefore did not make those two edits safe.